**Q: How do I list cameras, switch between them and show a self-preview with Zoom's Windows Video SDK?**

All of that belongs to `IZoomVideoSDKVideoHelper`, the helper for your own camera in the Zoom Video SDK for Windows. As the Zoom plugin's Windows API reference in Anthropic's knowledge-work-plugins repository documents it, `getCameraList()` returns the available cameras as `IVideoSDKVector<IZoomVideoSDKCameraDevice*>*`, and `getNumberOfCameras()` returns the count as `uint32_t`. To change device, call `switchCamera(deviceId)`, and to rotate the camera output, call `rotateMyVideo(rotation)`. Those two return `bool`.

For the preview, `startVideoCanvasPreview(hwnd, aspect, resolution)` shows your video, where `hwnd` is a window handle, and `stopVideoCanvasPreview(hwnd)` ends it. Both preview calls return `ZoomVideoSDKErrors`.